A field technician is fitting out a new warehouse. The job includes desk handsets, a shared phone in the break room, a conference room that should take calls, and an emergency location for the building. She asks whether her provisioning tool needs a separate Zoom permission for each task.

One classic OAuth scope lists APIs for all of it. The Zoom plugin's classic scopes reference, found in the oauth skill of `partner-built/zoom-plugin` in `anthropics/knowledge-work-plugins`, associates `phone:write:admin` with device and site administration. For handsets it names Sync deskphones, Add a firmware update rule, Update firmware update rule and Update provision template of a device. For shared spaces it names Add a Zoom Room to a Zoom Phone, Assign phone numbers to a common area and Assign calling plans to a common area. Add an emergency service location also appears under that scope.